Chen has agent instructions in one repository, prompt snippets in a notes app and helper scripts on his desktop. Before his consultancy ships an executive assistant to a client, he wants one tidy folder where each piece has a known place.

The Claude Cookbook's chief of staff agent (published September 12, 2025) shows such a layout for the Claude Agent SDK in Python, all inside `chief_of_staff_agent`:

- `CLAUDE.md` is memory, with context such as budgets, runway and revenue.
- `.claude/output-styles` holds output styles for different audiences.
- `.claude/commands` holds slash commands, which are prompt shortcuts.
- `.claude/agents` holds subagents, the specialists that receive delegated work.
- `.claude/hooks` holds hook scripts that run around tool calls, configured in `.claude/settings.local.json`.

The agent uses the Bash tool to run scripts such as `hiring_impact.py`. Its examples set `cwd="chief_of_staff_agent"` and use `setting_sources=["project", "local"]` to load hooks.